SEP-1330, a Model Context Protocol (MCP) proposal created 2025-08-11 to improve elicitation enum schemas, gave three reasons for its design. The first was standards compliance: its patterns align with the official JSON Schema specification and work with existing JSON Schema validators. The second was flexibility, since it supports plain enums and enums with display names, for both single and multiple choice. The third was a client implementation in fast-agent, which showed that a group of checkboxes adds minimal overhead compared with a single checkbox. The SEP is Final and historical; the current specification is authoritative.